**Q: YouTube cookies on claude.com must count as marketing, right? So I can refuse them?**

Anthropic classes them differently. The YouTube cookies on anthropic.com and claude.com are listed as necessary cookies, the category that provides the basic functionality of Anthropic's Services and cannot be refused. There are seven, with three lifespans:

- 13 months: `__Secure-YEC` and `__Secure-YENID`.
- 6 months: `__Secure-ROLLOUT_TOKEN`, `__Secure-YNID`, `VISITOR_INFO1_LIVE` and `VISITOR_PRIVACY_METADATA`.
- The session only: `YSC`.

Their stated purposes vary across security, functionality and support preferences. `VISITOR_INFO1_LIVE` carries the purpose "Security Advertising", yet it still sits in Anthropic's necessary category.